After a trade show, an events marketer returns with a long list of contacts and no time to write to them all. He also knows that older leads have gone quiet and that new website visitors often leave without speaking to anyone. He asks what jobs an AI sales agent is supposed to cover.

Spara's listing in the Claude Marketplace names five jobs for its agents. According to Spara, the agents engage and qualify every website visitor, run interactive AI product demos, reactivate dormant leads, follow up after events, and handle customer onboarding. Three of these match his problems: event follow-up for the trade show contacts, reactivation for the quiet leads, and engagement and qualification for site visitors. Spara says the agents do this by talking directly to buyers over chat, phone, email, and text.